What stays the same if a project switches how it reaches Claude on Google Cloud? It keeps authenticating with Google Cloud credentials (Application Default Credentials count), keeps seeing charges on the Google Cloud bill, keeps using the Anthropic SDK for its language, and keeps the Claude API IDs for Claude 4.6 and later models. Those four points are common to Claude Models on Google Cloud (Anthropic managed) and Claude Models on Google Cloud (Google managed). IAM access does not carry over, because each offering is granted separately through its own roles.